**Three questions before running model code on the bare machine**

An astronomy club's developer processes telescope images on a spare computer that is wiped and reimaged after every session. Running Claude's scripts straight on that machine, with no container, looks like the quickest route.

That route is client-side direct execution of programmatic tool calling: the application offers Claude a code execution tool, describes its functions, and runs the returned code locally. Choose it only when all three of these hold:

1. The application can safely run arbitrary code.
2. The smallest implementation is what the developer wants.
3. Anthropic's managed offering doesn't fit the need.

The code is untrusted and unsandboxed, and tool calls can carry code injection. If the managed feature on the Claude API (code execution tool `code_execution_20260120` or later, supported models such as Claude Sonnet 4.6) does fit, the third condition fails.